**Q: I'm just starting with MCP and Claude in Python. Do I have to write all the conversion code for MCP tools myself, or does Anthropic's SDK have something for that?**

The SDK has helpers for it. The Anthropic Python SDK added conversion helpers for MCP (Model Context Protocol) in version 0.84.0, released on 2026-02-25. They cover three kinds of MCP objects: tools, prompts, and resources.

The helpers were new in that release, so 0.83.0 (2026-02-19) and older versions do not have them. Before you write your own conversion layer, confirm that your environment has version 0.84.0 or a later release of the Python SDK.